Samuel supports developers at an organization that has the HIPAA configuration applied. Two of them compare screens: one is asked to approve most actions from the start, and the other, who updated recently, sees far fewer prompts.

Their Claude Code versions account for the difference. With the HIPAA configuration applied, terminal and VS Code sessions on v2.1.326 or later start in auto mode by default, so a classifier model reviews actions instead of the developer. On v2.1.285 through v2.1.325, an eligible session starts in Manual mode by default, and Claude Code asks before most edits, shell commands, and network actions.

To keep terminal sessions starting in Manual mode, Samuel sets `permissions.defaultMode` to `"default"` in managed settings. Developers could still switch to auto mode, so to remove it for the organization he sets `permissions.disableAutoMode` to `"disable"` in managed settings.